Developers who expect an MCP server to forward a bearer token with each webhook, obtain credentials through an OAuth client-credentials grant, or add an OIDC identity token for the tenant will find none of these in the event delivery design. HMAC is the only authentication defined between the server and the callback endpoint. All three token mechanisms were left out of SEP-3415, the Events extension for the Model Context Protocol (created 2026-10-05, status Final), and may be taken up in a later revision should deployment experience justify it.